To draw its floor view, the `daily-production-report` skill in Anthropic's claude-for-manufacturing plugin needs a saved record of where each machine sits. Step 9a produces that record, but only during an attended setup turn; on all later runs, the same step 9a reads it back. In chain 3 the morning report inside the pulse draws on that same plant profile. The shape of this record, written and read by one skill, is fixed by the floor layout contract, `floor-layout.md`, which is at contract version 2.